A developer at a furniture retailer is building a help bot that answers assembly questions from the company's manuals. She wants each answer to point back to the manual it came from. She also plans to prototype on `claude-opus-5-5` and may later move simple questions to `claude-haiku-4-5-20251001`, and she worries that attribution would stop being offered after the switch.

Search result content blocks on Claude Platform suit this bot, and the choice of model doesn't restrict them, since every Claude model supports them. A `search_result` block wraps a piece of retrieved text with a `source` and a `title`, and citations in the response carry both values. She sends the same block to either model:

```json
{
  "type": "search_result",
  "source": "https://example.com/manuals/bookshelf",
  "title": "Bookshelf assembly manual",
  "content": [{ "type": "text", "text": "Attach the back panel last." }],
  "citations": { "enabled": true }
}
```